**Prefix matching and dot segments in a Sandbox Runtime decider**

`/public/../admin` passes a check for the prefix `/public/`, yet an upstream server may resolve the dot segment. For that reason a decider process working with Anthropic Sandbox Runtime's proxy must reject `..` and `%2e%2e` on its own if it matches by prefix. Exact matching behaves differently, since any odd spelling of a permitted path simply fails to match and is refused. The cause is that the proxy passes the target through untouched, with escapes and dot segments unresolved, in the `path` and `query` fields of the `srt-proxy` `req` frame (the latter omitted when no query exists).